**Q: New to administering Claude for Government. Readiness says "Assign a seat tier to the organization". What's it complaining about, and who fixes it?**

That check is unfinished when no seat tier is available to your organization at all. A seat tier determines which models are allowed and what usage limits apply. Until the organization has at least one tier available, no member can be given a seat.

You clear it as the organization owner, unless the step names someone else, in which case that party clears it. Read the step on the Readiness page (**Settings > Readiness** in the organization admin portal) to see which applies. It is a different check from **Assign seat tiers to members**, which concerns an individual active member who has no tier.